**Q: When the S&P Global earnings preview quotes management, does it tidy up the filler words and half-finished sentences so they read better?**

A: No. The Verbatim Quote Rule of the `earnings-preview-single` skill (S&P Global plugin, Anthropic's `anthropics/financial-services` repository) requires any management quote in `<blockquote>` tags to be copied word for word from the transcript, with filler words and sentence fragments included. Paraphrasing, rearranging, combining sentences from different parts of the transcript and cleaning up are all prohibited, so that each blockquote can be verified against the transcript. If Claude cannot find the exact phrase, it must not present it as a direct quote. It paraphrases in narrative voice without blockquote formatting instead, as in the skill's example: "Management noted that data center demand remains significant".